Sofia stores a snapshot of her organization's Claude Code Review settings every night so that she can work out what changed. The snapshots miss edits made twice in one day.

The Claude Compliance API's `claude_code_review_config_updated` activity (`GET /v1/compliance/activities`) already carries the earlier values: `previous_enabled`, `previous_environment_id`, `previous_model`, `previous_per_review_limit_usd`, `previous_repo_monthly_limit_usd_cents`, `previous_review_level`, `previous_show_tips` and `previous_verification_enabled`. She can compare each with its current counterpart. Missing fields need care. `previous_enabled` and `previous_show_tips` are absent when no configuration existed before the update. The environment, model, per-review limit, level and verification fields are absent in that case too, and also when no value had been set. `previous_repo_monthly_limit_usd_cents` is absent when no default was set.